**Looking through our logs, half the user messages to our Claude Fable 5.1 agent are just "go ahead" or "continue." What's going on there?**

Those replies trace back to two habits. Claude Fable 5.1 sometimes describes what it would do next ("Next, I'll …") and ends the turn without doing it, and it sometimes asks permission for a step the original request already covered ("Shall I apply this?"). Either way, the user has to prompt it onward.

Whether that's a problem depends on your product. The pauses suit pair programming and other human-in-the-loop work, where a person follows along. They don't use the model's full long-horizon capability, though. On complex asynchronous workloads, add a system prompt nudge telling the model not to end its turn before the work is done.